**Managing ads on several platforms from Claude**

An advertiser who runs campaigns on Reddit Ads, Snapchat Ads, TikTok Ads or LinkedIn Ads, alongside Google Ads, Meta Ads, Microsoft Advertising, Apple Ads or ChatGPT Ads, may want to report on and manage those accounts without leaving Claude. The Claude marketplace lists a plugin for that job, and its description names all nine of these ad platforms as covered. That plugin is called OG Ads Manager.